A lab manager asks Claude Desktop to tidy up a folder of instrument readings and watches several commands run before she has read any of them. She still wants Claude to do the work, but she would like a chance to say yes first.

Claude for Government has a setting for this, **Require approval for each command**. With it on, Claude Desktop asks the member before Claude uses its shell tool, the tool that runs shell commands. It is off by default, and while it is off, commands can run without asking. The setting applies to Claude Desktop and Claude Code. A tenant administrator or organization owner turns it on from the admin portal's **Config** page under **Integrations**. It adds a prompt and keeps the capability, whereas the separate **Shell commands** setting determines whether Claude can run shell commands at all.